The fund-summarizer skill belongs to the Morningstar plugin for Claude and is used when summarizing a fund or an ETF. Its summaries draw together Morningstar ratings, returns, risk, holdings and fees, and they include caveats. The plugin that contains the skill works with Morningstar's proprietary data and research through the Morningstar MCP server.